Before members of a Team or Enterprise organization can ask Claude to fetch and work with an emailed PDF or Office file, someone in a specific role has to act first. That person is an Owner or Primary Owner, and the step is enabling Claude's Gmail connector. Attachments still cannot be opened if the organization blocks reading email or requires approval for it, and some organizations do not have the feature at all.